Task 5 (Report Assembly) of Anthropic's initiating-coverage skill carries an instruction headed "SPARE NO TOKENS OR EFFORT." It tells Claude to use the entire token budget if needed and to write every part of the final equity research report in full, with no summaries or placeholders. All 25-35 charts from Task 4 are to be embedded throughout the document, and every financial table is to be extracted from the Excel model without skipping any.